One subsidiary of a toy manufacturer reaches Claude through Google Cloud and another through AWS. The developer merging their activity events into a single report added "generate API key" to both setup lists.

That step should be struck from both. Organizations on Claude Models on Google Cloud (Anthropic managed) and on Claude Platform on AWS don't create a Compliance Access Key or an Admin API key. To read the Compliance API Activity Feed or call the Safety Cases API, each uses what its platform provides:

- **Claude Models on Google Cloud (Anthropic managed):** the platform's credentials, and its base URL without the workspace.
- **Claude Platform on AWS:** the platform's base URL and credentials.

The feed's path is `GET /v1/compliance/activities`, and requests take the `anthropic-version` header. On the Google Cloud side, the developer has to drop the workspace from the base URL.